**Q: We run payroll in Gusto and use Ramp and Expensify for cards and expenses. Does connecting those help at tax time?**

Each adds something to the tax-season-organizer skill in Anthropic's small-business plugin. Gusto supplies payroll actually run: wages, withholdings and contractor payments. Quarterly estimates then stop guessing at payroll figures, and 1099 prep can reconcile contractor payments against what Gusto already filed. If Gusto shows a 1099 was already issued for a payee, Claude flags it rather than preparing a second one. Ramp and Expensify add card spend and expense detail for the deduction side of the estimate, plus vendor payment detail that helps confirm the 1099 list is complete. Expensify's receipt filter finds expenses that will not survive substantiation.